# Claude for HR teams: what it produces and what it needs

HR applies the same policies and processes to many people, so its written work has to stay consistent from one employee to the next. Claude supports that work once it can reach the team's tools and files. It can build documents and decks from the team's templates, such as an onboarding plan, a policy update, or a leadership readout. It can write drafts that the people involved finish, produce work that follows company policy, and store routine requests for reuse. One boundary holds throughout: Claude can prepare the material for a decision, while the HR team makes decisions about people.

Setup is done once and takes a few minutes. It has three parts.

**Connectors.** A connector opens a tool the team already uses, such as Google Drive, to Claude. Claude searches and reads the policies and templates there under the same permissions as the user, which removes the need to upload files one at a time. Whether Claude asks for approval before an action like changing a record depends on the permission setting.

**A project.** A project gathers the files and instructions that get reused, such as the handbook and templates. Every chat started inside it draws on them. The employee handbook, onboarding, a review cycle, and benefits enrollment are each a reasonable subject for a project.

**Skills.** A skill is a saved set of instructions for a single task, for example an onboarding checklist. Typing `/` and the skill's name in a chat runs it. The Human Resources plugin supplies a set of HR skills in one step.

After setup, chats in the HR project begin from the handbook and templates.